`plugin_name_taken`, returned with `409` by the Claude Plugins API, calls for one check first: whether your own earlier attempt created the plugin. A `409` on an upload almost never means that the request was stored, and the same holds for a `404`. On a `404`, review the IDs that were sent and the other causes of that status. If none of them explains it, treat the response as a `5xx`, meaning that the upload might have been stored and must be checked before it is sent again.